# Briefing: What the skill-creator Grader Reports

**Subject.** `grading.json` is the file produced by the grader agent of skill-creator, a plugin in Anthropic's anthropics/claude-plugins-official repository. It is found at `<run-dir>/grading.json`.

**Structure.** Seven top-level fields are defined: `expectations`, `summary`, `execution_metrics`, `timing`, `claims`, `user_notes_summary` and `eval_feedback`. The last one is optional.

**Verdicts.** Each item in `expectations` is a graded expectation made of its `text`, a boolean `passed` and the `evidence` behind the verdict. The aggregate figures are gathered in `summary`:

```json
"summary": {
  "passed": 2,
  "failed": 1,
  "total": 3,
  "pass_rate": 0.67
}
```

**Data taken from other files.** Two fields originate elsewhere. `execution_metrics`, which covers tool usage and output size, comes from the executor's `metrics.json`. `timing`, the wall clock timing, comes from `timing.json` and has three fields:

```json
"timing": {
  "executor_duration_seconds": 165.0,
  "grader_duration_seconds": 26.0,
  "total_duration_seconds": 191.0
}
```

In this sample the executor took 165.0 seconds and the grader 26.0 seconds, for a total of 191.0.

**Comments on the evals.** `eval_feedback` turns the grader's attention to the tests. It contains improvement suggestions for the evals and is included only when the grader identifies issues worth raising, so a `grading.json` without it is still complete. Inside are a `suggestions` list, in which every item names an `assertion` and gives a `reason`, and a single `overall` comment.